An industry analyst is writing a note on how much traffic developer tools send to language models. She needs hard numbers for one terminal company: how often its in-house agent is used and what share of that goes to Anthropic.

Anthropic's Warp case study supplies three figures. Warp Agent, Warp's own coding agent, had logged 40 million conversations in total. Of the tokens in those conversations (the units of text a model reads and writes), 65% were routed to Claude models. Warp also processed 55 billion Claude tokens per day on its platform. In her note, the analyst should mark the 65% as a share of tokens, the 40 million as a cumulative total and the 55 billion as a daily rate, all as reported in the case study.